# Worked example: changing response handling in anthropic-sdk-python

Suppose a contributor to the Anthropic SDK for Python (anthropics/anthropic-sdk-python) has set up the environment with `uv` and changes how some code under `src/anthropic/lib/` handles a response. The endpoint itself is the same as before.

Location matters because most of the SDK is generated code. An edit elsewhere would persist between generations but might produce merge conflicts with the generator's changes. The generator never modifies `src/anthropic/lib/` or `examples/`, so this patch sits in a directory it leaves alone.

To try a scratch script, the contributor runs `uv run python script.py`. After `source .venv/bin/activate`, plain `python script.py` works without the prefix.

Some tests use `inline-snapshot`, and their assertions now need updating. Other snapshots capture the HTTP requests that tests make, but with an unchanged endpoint it makes sense to update only the inline ones:

```bash
./scripts/test --inline-snapshot=fix -n0
```

The `-n0` turns off parallel execution, which is required because `inline-snapshot` and pytest-xdist are incompatible. Had the HTTP snapshots needed a refresh, the command would have been:

```bash
./scripts/test --inline-snapshot=fix --http-record -n0
```

Last, the contributor demonstrates the change with a new file, since anything in `examples/` can be freely edited or added to. The file `examples/<your-example>.py` gets the shebang line `#!/usr/bin/env -S uv run python`, and two commands make it executable and run it against the API:

```sh
$ chmod +x examples/<your-example>.py
$ ./examples/<your-example>.py
```